Moving faster on live matters while keeping control, and doing so with no risk to confidentiality or defensibility, is a benefit claimed for one integration in the Claude marketplace on claude.com. The claim comes from the listing for Everlaw. That integration connects a user's Everlaw database to Claude so that it can be searched and explored there.